**Reference notes: variables, lists and flags in Claude Code 2.1.316 and 2.1.317**

These entries cover configuration names and launch flags whose behavior was added or changed in two Claude Code releases.

**`CLAUDE_CODE_DISABLE_ULTRATHINK` (2.1.316).** This environment variable switches off the `ultrathink` keyword. The keyword runs its turn at `xhigh` effort in the terminal, and 2.1.316 brought VS Code into line with that.

**`CLAUDE_CODE_SUBAGENT_EFFORT` (2.1.316).** Subagents, the agents that work under a main session, take their effort level from this variable when nothing else names one. It replaces inheritance of the session's level in that case.

**`CLAUDE_CODE_DISABLE_NESTED_SESSION_ID` (2.1.317).** Its scope is self-hosted runners. When the value is `1`, a `claude -p` run started inside a session shares that session's ID and transcript, which is how earlier versions behaved.

**`autoMode.allow` and `"$defaults"` (2.1.316).** Auto mode has a built-in rule on scheduled-task prompts. Previously, writing an `autoMode.allow` list without the `"$defaults"` entry removed that rule. The rule now stays in place with such a list.

**`--resume` in the exit hint (2.1.317).** On exit, Claude Code prints a "Resume this session with" hint. That hint now includes the flags used at launch and places them ahead of `--resume`. A session started with `--chrome --debug`, for instance, gets a hint that repeats both flags first.